`anthropic_workspace`, `anthropic_workspace_member` and `anthropic_external_key` are three of the organization resource types in Anthropic's Terraform provider, which is in beta. Five more cover service accounts and federation: `anthropic_service_account`, `anthropic_workspace_service_account`, `anthropic_federation_issuer`, `anthropic_federation_rule` and `anthropic_federation_rule_workspace`. All of them need an organization-level credential, and an Admin API key covers only the first three of these eight. The Terraform Registry lists additional types and the data sources.